A developer adding a Claude login to a recipe-sharing site has the button working but doesn't know what her callback route will receive. Sign in with Claude, a Beta Service whose parameters can change, answers through the browser: `auth.claude.com` redirects it to the app's redirect URI. When the user approves, the query string holds a one-time `code`, the issuer `iss`, and `state`:

```text
https://app.example.com/claude/callback?code=AUTH_CODE&iss=https%3A%2F%2Fidentity.anthropic.com%2Fusers&state=RANDOM_STATE
```

A user who declines comes back with no code. That redirect carries `error=access_denied` and an `error_description`, still alongside `iss` and `state`:

```text
https://app.example.com/claude/callback?error=access_denied&error_description=the+user+declined+the+request&iss=https%3A%2F%2Fidentity.anthropic.com%2Fusers&state=RANDOM_STATE
```

Her route therefore handles both shapes and does not assume that `code` is present.